Scores of 89.9% and 93% show what Anthropic means when it says advanced models are starting to saturate benchmarks. The 89.9% figure is the share of tasks solved by Claude Opus 5.5, and the 93% figure belongs to Claude Fable 5.2. Both results, as Anthropic reported them in "How to evaluate new models," come from a subset of SWE-bench Pro rather than the full benchmark.